A student who finished a conference exercise has made several test containers for an agent's notes and wants to know how to update, archive or delete them, and what else the command line offers.

The preview `ant` CLI used in Anthropic's "Agents that remember" workshop splits its commands for Claude Managed Agents memory stores into three groups, each documented by `--help`:

```bash
ant beta:memory-stores --help
ant beta:memory-stores:memories --help
ant beta:memory-stores:memory-versions --help
```

`beta:memory-stores` handles the stores themselves, with CRUD operations: create, retrieve, update, list, delete and archive. `beta:memory-stores:memories` works on individual memory entries inside a store. `beta:memory-stores:memory-versions` covers edit history. Archiving or deleting a whole store therefore falls under the first group. A memory store is the persistent filesystem-like store that an agent reads from and writes to across sessions.